IP-based restrictions have no place in the AWS KMS key policy for a customer-managed encryption key (CMEK) on Claude Platform on AWS, so don't add them. Workspace scoping is done with lists instead, either compartment IDs under `StringEquals` or full workspace ARNs in `aws:SourceArn`. Each list you write must contain all of the workspaces that the key is already attached to.